# Claude API status codes that are easy to confuse

Several HTTP errors from the Claude API sound alike but point to different problems. Each comes with a status code and an error type string.

**500 or 529?** Both originate on the service side and both can be retried. A 500 `api_error` signals an issue in Anthropic's service. A 529 `overloaded_error` says that the API is overloaded for the moment.

**402 or 429?** Money problems arrive under two codes. A billing or payment problem is a 402 `billing_error`. A monthly spend cap, despite being about spending, is reported as a 429 `rate_limit_error`, the same code and type used for too many requests. An ordinary 429 may be retried, but the spend-cap 429 may not, and neither may a 402.

**401, 403 or 404?** All three block access, and none is retryable.

| Status | Type | What went wrong |
| --- | --- | --- |
| 401 | `authentication_error` | The API key is missing or invalid |
| 403 | `permission_error` | This credential is not allowed to perform the operation |
| 404 | `not_found_error` | The endpoint is unknown, or the model is not found or not available to the organization |

The last row surprises people: a model that an organization cannot use normally shows up as a 404 rather than a 403.

**400 or 413?** These two describe a fault in the request, so resending it unchanged is pointless. A 400 `invalid_request_error` covers an invalid format or invalid parameters. A 413 `request_too_large` means that the request exceeds size limits.